**Hosts needed to sign in and run inference**

Signing in to Claude Desktop on Claude for Government takes place in the user's default browser, so network rules must let that browser reach the agency's identity provider and the Claude for Government sign-in service, a separate host supplied by the Anthropic representative. The browser also needs one more host, which the desktop app itself uses to load configuration and run model inference. That host is the Claude for Government service hostname, given to the agency at onboarding.